**Lost the original token? The vault API won't return it**

Imagine a team that stored an OAuth client secret for an agent months ago and now wants the same value for a second project. Asking the Claude Managed Agents API for it will not work, because responses never include secret values that were supplied to a vault, the credential store Anthropic manages for you. This behavior is called write-only, and it covers `client_secret` along with `access_token`, `refresh_token`, `token` and `secret_value`.